The `jwks` field on a Workload Identity Federation issuer, the Claude Platform resource that registers an OIDC identity provider, accepts three values that set how Anthropic obtains signing keys. `{"type": "discovery"}` fits a provider that serves `/.well-known/openid-configuration` at the issuer URL. `{"type": "explicit_url", "url": "..."}` points directly at a JWKS endpoint. `{"type": "inline", "keys": [...]}` uploads the key set itself, which suits providers that are not reachable from the public internet.